**How strictly do I compare the `resource` values? We run production and staging MCP servers.**

Full matches are required, with three allowances: ignore a trailing slash, the letter case of the host, and a default port. This is the Resource check in Enterprise Managed Auth for Claude connectors (Team and Enterprise plans), and it looks at two inputs.

The `resource` claim sits in the identity assertion, the signed JWT. Each value in it must fully match the `resource` that one of your MCP servers publishes, and staging servers count. The `resource` parameter (RFC 8707) sits in the token request. It must fully match a server that the claim names or, when the assertion has no such claim, any of your servers. A failed parameter is rejected with `invalid_target`.